Seven stubbed TODOs in the API route handlers under `app/api/` make up the hands-on work of Anthropic's Claude Managed Agents workshop about a fictitious M&A research team. Participants complete them one by one and watch the app come alive, while the interface, event reducer, agent definitions and provisioning scripts are supplied ready-made. Running `bun install && bun dev` serves the app at http://localhost:3000. This exercise is the Deal Desk starter, kept in the `production-ready-agent/starter` folder of the cwc-workshops repository on GitHub as unmaintained workshop sample code.